SEP-2243, the Model Context Protocol (MCP) proposal on HTTP headers for the Streamable HTTP transport (created 2026-02-04, status Final), gives deployments a recommendation about request order. Deployments SHOULD reject requests with oversized or excessive headers early in the pipeline, which means before performing Base64 decoding or body parsing. The aim is to mitigate denial-of-service risks from crafted payloads. As a finalized proposal, it records the design as accepted, and the current MCP specification remains the authority for requirements.